"Scale" covers Days 61–90 of the 90-day pilot roadmap in Anthropic's Enterprise AI Transformation Guide for Life Sciences, the month that converts pilot results into an expansion mandate. Teams run a post-mortem that looks past the headline numbers to workarounds, surprises and adoption patterns. They then take results to the steering committee, presenting metrics against the baselines set in month one, and secure budget and sponsorship for the next wave.